**Which extension adds file handling to an existing Claude connector**

A developer whose remote MCP server is already working as a Claude connector, and who now wants its tools to accept files from Claude or send files back, builds on an MCP extension that is still experimental. Breaking changes to it are to be expected, so code written against it today may need updates. The extension is named File Uploads and Downloads, and its identifier is `io.modelcontextprotocol/files`. Claude's file transfers for connectors use it.